**Annotated walkthrough: a repository setup script, line by line**

This script prepares a session from inside a `limited` cloud sandbox on Claude Managed Agents (beta, header `managed-agents-2026-04-01`). Each step shows the result once the restrictions apply. Unless noted, errors arrive in stages from December 14, 2026.

| Step | Session's organization's key | Another organization's key |
| --- | --- | --- |
| Add a file to the session | 400 | 400 or 403 |
| Rotate the repository's token | 400 | 400 or 403 |
| Create an `environment_variable` vault credential | 403 (starts at a later date) | 403 |
| Update `auth` on a `static_bearer` credential | 403 (starts at a later date) | 403 |
| Read or archive a vault credential | Unaffected | 403 |

*File steps.* With another organization's key, the upload that precedes the first step returns 404, as a download would, while other Files API requests return 403. With the session's organization's key, reading or deleting session resources is unaffected, even though adding a file is rejected.

*Credential steps.* The same 403 and timing hold for creating a `static_bearer` credential, updating `auth` on an `environment_variable` one, and creating an `mcp_oauth` credential or updating its `auth` without a `refresh` block. C# and Go spell these `Auth` and `Refresh`.

*A tempting workaround.* Someone may propose deleting the credential and creating a fresh one, since the session's organization's key can delete vaults and credentials. Deleting or archiving leaves the credential, or every credential in the vault, unusable for good, and the create call can fail with any key. Run both calls from your own machine, CI or servers.